When `error.details.error_code` reads `slack_channel_set_up_environment_not_found`, the Claude Tag API (in beta, restricted to Claude Enterprise organizations) could not find the environment named in a Slack channel setup request. The status is `404` and the message is:

```text
settings.environment_id: names no environment the organization can use
```

Setup of the channel stands, although nothing was stored. Fix the environment setting first. Then change the channel's settings, or submit the setup request again.